**Q: I keep seeing prompts that begin with "You are a..." and I've always assumed that's decoration. Does naming a role actually do anything in the Claude API?**

It does more than decorate. When the system prompt you pass to the Claude API specifies a role, Claude tries to respond the way someone in that role would respond. The system prompt is the string you send through the `system` parameter of `client.messages.create`.

Assigning a role is one of three benefits. A system prompt also gives Claude guidance on how to respond, and it helps keep Claude on task. An opening such as "You are a patient math tutor." sets the role, and follow-up lines such as "Guide them to a solution step by step." supply the guidance.